# Retiring a hand-written request checker

A farming co-op's crop-advice app has its own Rust struct for Claude requests, with every field optional and a function that checks at run time whether the essentials were filled in. Keeping that checker current has become a chore.

The Anthropic Rust SDK (beta) does this job with its types. `MessageCreateParams::builder()` starts a request to the Claude API, offers a method for each parameter, and finishes with `.build()`:

```rust
let params = MessageCreateParams::builder()
    .model(Model::ClaudeOpus5_6)
    .max_tokens(1024)
    .messages([MessageParam::user("When should I sow winter wheat?")])
    .system("Be brief.")
    .build();
let message = client.messages().create(params).await?;
```

Leaving out a required parameter makes the code fail to compile, so the mistake shows up during the build. In this example `.build()` has no `?` after it, and the co-op's run-time check for missing required fields can be deleted.